# Decision guide: which procedure fits your MCP tunnel connect token change in Claude Enterprise?

The connect token is the credential that the tunnel client of a Claude Enterprise MCP tunnel reads at startup. Work through these questions before changing it.

**Did the token leak?** Use the procedure for responding to a leaked credential and skip routine replacement. This holds for research preview tunnels too.

**Is this a research preview tunnel?** Look at the tunnel's page in claude.ai. Any one of three signs identifies it: a **Beta** badge, the label **Beta token**, or the absence of a **Connect tokens** section. Read "Upgrading from research preview" first.

**How is the install deployed?**

| Deployment | Instructions to follow |
|---|---|
| Helm, and you create the token's Secret | Put the token in a new Secret and point `tunnel.connectTokenSecret` at it |
| Helm, and a secrets tool writes the token | Keep the existing Secret and restart the pods |
| Docker Compose | Run a second tunnel client briefly, with commands run in the install's deployment directory |
| Argo CD or `kubectl apply`, Kustomize included | Helm instructions, wherever the tool has none of its own |

For the secrets-tool row, have the tool write the new token and confirm that the Secret contains it. Then give `tunnel.tokenVersion` any new value, apply the change, and wait until the old pods are gone and every new pod is Ready.

**What is the install called?** Unless a step says otherwise, Helm commands assume `values.yaml` and the name `mcp-tunnel`. An install with a different install name substitutes that name for `mcp-tunnel` in all of its steps and commands.